A developer at a travel-booking company is writing an internal runbook for its itinerary assistant, which calls Claude on Google Cloud's Agent Platform. He copies instructions about storage and keys from Anthropic's general pages on Enterprise Frontier Safeguards (EFS), then notices that they describe a different environment from the one his team uses.

The mismatch has a simple cause. EFS is the beta feature that keeps encrypted copies of covered prompts and responses, and its other pages describe the Claude Console. They are not written for Google Cloud's Agent Platform.

For four topics, namely storage, keys, Transcripts, and Safety Cases, a customer using EFS on Agent Platform should ask its Anthropic account team. That is the same team that supplies access and the setup guide. The developer can send his questions on all four and build the runbook from the answers.